**The token limit and model behind the Cookbook's finance examples**

A limit of 4096 is set through `max_tokens=4096` on the Skills requests that build Excel, PowerPoint and PDF documents in "Claude Skills for financial applications", a Claude Cookbook notebook from October 15, 2025. The value is fixed inside `create_skills_message`, the notebook's Python helper function that calls the beta method `client.beta.messages.create` of the Anthropic SDK. The same call selects the model, and the model paired with that limit is `claude-sonnet-5-5`.